Lena, a TypeScript developer at a property management firm, has code that can capture the screen, click and type in the firm's old lease program. Next on her list is a loop that sends the conversation to Claude, looks for requested actions, runs them, returns results and decides when to stop.

The SDK can run that loop for her. Her action methods belong in a subclass of the computer toolset, a beta class for computer use in the Anthropic TypeScript SDK and in the Python SDK (version 1.12.0 or later). She creates an instance of her subclass and passes it in `tools`, along with the prompt that describes the task. Tool Runner, an SDK helper, then runs the loop. It keeps going until Claude replies without a tool call, and at that point the run ends.